**What the SSH sandbox status in Claude Desktop compares with the policy**

The sandbox status of a Claude Desktop SSH remote session is Claude Code's own report, and Claude Desktop compares only part of it with the policy. It doesn't compare the folders that the sandbox allows with the policy's folders. For network hosts, Claude Desktop 3.6556.1 or later reports `overridden` if the report lists the allowed hosts and one from the policy is missing. Network hosts that the remote host's own settings add aren't checked.